Code that assumes exactly one signature line per checkpoint needs fixing before February 5, 2027, if it is your own verifier for the beta Access Transparency log. Until that date the log serves checkpoints (signed statements of its contents) with just an ECDSA signature, and from then on each has two. People who run `axt-verify` are unaffected and need not act. The ECDSA key keeps signing; the extra line comes from the ML-DSA-65 key that Anthropic adds beside it.